The `user.interrupt` event is how you restart a self-hosted Claude Managed Agents (beta) session that a memory store mount failure left `idle`. Sending it puts the session's work back in the queue, and whichever worker claims it next attempts the mount again. Order matters: first correct the cause on the worker host, such as a leftover store directory or an unwritable `/mnt/memory`, and send the event only afterward.